Staff at an auction house attach catalog PDFs and photos of lots when working in Cowork. A developer building a word-frequency report notices that "content", "not" and "shown" rank near the top.

Those words come from placeholders. A Compliance API local session transcript, available to Claude Enterprise organizations, returns text only and substitutes two kinds of stand-ins for everything else. An image, PDF, or other binary or structured block turns into a `text` block reading `[<block type> content not shown]`, for instance `[image content not shown]`, with `truncated` set to `true`. Inside a tool result, the non-text items collapse into a single `[N non-text item(s) not shown]` entry, and the tool result block's `truncated` is `true`.

Filter both patterns out before counting words. The original photos and PDFs cannot be recovered from the transcript.